**Enterprise Frontier Safeguards: beta status and naming**

Enterprise Frontier Safeguards, labeled EFS ZDR, is a data handling arrangement for the Claude API and is in beta. It exists alongside legacy zero data retention (Legacy ZDR), so the bare abbreviation "ZDR" needs a rule. During the EFS ZDR rollout, Anthropic's documentation uses "ZDR" to mean Legacy ZDR everywhere except in the Enterprise Frontier Safeguards guide. A statement about "ZDR" found outside that guide therefore should not be read as a statement about EFS ZDR.